At the moment Claude calls a tool that renders an MCP App, the ordering key that the server generated for that call gets recorded. This follows from two things: the key travels inside the result's `structuredContent` field, and Claude saves tool results with the conversation. The place where the supersession key, used to elect the newest widget copy, ends up is the conversation transcript.